A progress update's thinking block does more than hold the words that users read. Progress updates are notes that supported models such as Claude Sonnet 5.5 write between tool calls, shown in beta on the Messages API. The visible text is a summary, while the block itself supplies Claude's full note on the following request. For that reason the app adds the entire response to `messages`, just as with any thinking block. In Python:

```python
messages.append({"role": "assistant", "content": response.content})
```